**`created_at`, `last_sync_ended_at` and `last_sync_read_sha`**

`created_at` and `last_sync_ended_at` are RFC 3339 timestamps on each plugin marketplace returned by List Plugin Marketplaces, in the Plugins API for Claude Enterprise organizations. `last_sync_read_sha` holds a commit SHA from the connected Git repository:

```json
"created_at": "2026-03-14T09:26:53.589793Z",
"last_sync_ended_at": "2026-03-14T09:26:53.589793Z",
"last_sync_read_sha": "9fceb02d0ae598e95dc970b74767f19372d61af8"
```

When a marketplace is not synchronized from a repository, both `last_sync_` fields are null. `last_sync_read_sha` is also null until a synchronization attempt has first read the repository.